**Filtering the sandbox violation report in the TypeScript Agent SDK**

Selected lines can be dropped from the violation report that the TypeScript Agent SDK's sandbox produces. You describe them with a map from strings to string arrays: the key picks commands by matching part of the command, with `*` covering all of them, and the array holds text to look for in a violation line. For example, `{ "*": ['/etc/hosts'] }` removes violations mentioning `/etc/hosts`, whichever command is involved. The map belongs in the `SandboxSettings` object given to `query()` as `sandbox`, in a field that is `undefined` by default: `ignoreViolations`.